On the wire, Claude Models on Google Cloud (Anthropic managed) matches the Claude API in most respects. This Anthropic-operated service, reached through a Google Cloud project, accepts the Claude API's request bodies, streams the same way, returns the same responses, and reads the `anthropic-version` and `anthropic-beta` headers. The exception is the URL, which is not the Claude API's. SDK clients for the platform build that endpoint themselves from configuration values such as the project ID and workspace ID, so it should never be written by hand in SDK code.